`all-mpnet-base-v2` is the example of a larger embedding model that the Claude Cookbook recipe "Tool search with embeddings" (November 24, 2025) names for improving search quality. The recipe suggests experimenting with different embedding models like this one when building embedding-based tool search for Claude. As an alternative, it proposes hybrid search, which combines semantic matching with keyword matching, and it names BM25 for the keyword side.